**`GET /v1/organizations/spend_limit_increase_requests/{spend_limit_increase_request_id}`**

This Claude Enterprise Admin API endpoint returns a single SpendLimitIncreaseRequest, a member's request for a higher spend limit, identified by its `slir_`-prefixed ID. It needs the `read:spend_limits` scope. A 404 comes back in two cases: the request isn't found in the organization, or the requester is no longer a member. The API is in public beta for Enterprise organizations with usage credits enabled.

```bash
curl "https://api.anthropic.com/v1/organizations/spend_limit_increase_requests/slir_01AbCdEfGhIjKlMnOpQrSt" \
-H "x-api-key: $ANTHROPIC_ADMIN_KEY"
```